An empty `<database>_restored` database is waiting, and the maintainer of a telescope-scheduling app is ready to fill it from her desktop to test a backup of self-hosted Claude Managed Agents on Kubernetes. Her instinct is to paste the connection string from the server values file unchanged.

It needs three edits first. Change the database to `<database>_restored`. Remove any password, since the command prompts for it. Point any certificate path at a copy on her own machine. She also needs a `pg_restore` with the same major version as the database server.

```bash
age -d -i cma-backup.agekey cma_server-<old-version>.dump.age \
 | PGSSLMODE=require pg_restore -d '<connection-string-for-restored-database>' --no-owner --exit-on-error
```

The two file names stand for the paths of the backup key and the backup, which the `age` tool decrypts. A load with no error is a pass. No server should be started on that database.